# Forum thread: "My session stopped, then my subagent's fetches all failed"

**Question.** I run a multiagent session on Claude Managed Agents (beta, header `managed-agents-2026-04-01`). The API accepted my agent's web tool settings. Later a session emitted `session.error` and sat in `idle`. I waited and nothing happened. Why?

**Answer.** A session validates the `web_search` or `web_fetch` configuration again when it first initializes the tool. A setting accepted at create or update time can be invalid by then. The session reports that with `session.error`, returns to `idle` and never retries by itself, so waiting will not help. Do three things:

1. Update the session's tools with a corrected setting.
2. Update the agent too, so that new sessions start with the correction.
3. Send a new `user.message`.

**Follow-up.** That worked. I corrected it by replacing the `allowed_domains` list for `web_fetch`. Now an agent in my `predefined_agents` list of `subagents` gets `url_not_allowed` on every fetch.

**Answer.** Read the error text. If it includes `no domain is permitted`, the `allowed_domains` lists that apply to that agent's thread have no domain in common. `allowed_domains` names the only hosts a tool may reach, and each list in force has to cover the host. With an empty overlap, Managed Agents leaves the tool available to the agent, fails each call, and states the situation in the tool description that the model sees.

Keep the listed agent's `allowed_domains` inside the list of the agent that the session runs. For example, a listed agent that allows `docs.example.com` fits under a session-level entry of `example.com`, since a domain covers its subdomains.